**Decision guide: how much work does a new privacy regulation create?**

The reg-gap-analysis skill in the privacy-legal plugin (Anthropic's claude-for-legal repository) sizes a regulation through a series of questions.

**Does it reach the company at all?** Check whether the company has data subjects in the jurisdiction, whether it crosses the revenue, user count or data volume threshold, and whether a sector carve-out applies. Wrong jurisdiction, below threshold or a different sector ends the analysis with one line: "Doesn't apply. Here's why: [reason]. No action needed."

**If it applies, when?** Establish the effective date, the enforcement date and any phase-in. The first two are separate questions, since enforcement often starts later. These dates deserve suspicion when they are cited from training knowledge. The skill names new state-law effective dates, enforcement-begins dates and article/section pinpoints as the highest-fabrication items in privacy gap analyses, and says to spot-check them first.

**How much is new?** According to the skill, many "new" state privacy laws are 90% CCPA (California Consumer Privacy Act) with tweaks. The target of the analysis is therefore the delta from existing compliance, not the full text.

**Which gaps come first?** After requirements have been compared with current practice, the skill sorts the gaps by three criteria:

1. *Hard deadline with teeth.* An effective date combines with active enforcement and real penalties.
2. *Effort-to-impact ratio.* Updating policy language is cheap, while rebuilding a product is not.
3. *What is already half-done.* A company that is 80% there for GDPR may face only a small state law delta.

The first criterion relies on the dates gathered during scoping, and the third repeats the scoping idea that prior compliance work reduces what remains.